Consumer/Retail is one of five industries in the Frameworks Reference, a file in the competitive-analysis skill of the Market Researcher agent plugin in Anthropic's anthropics/financial-services repository. For this industry the file gives two common axis pairs for a 2x2 matrix, meaning two choices of the dimensions that divide the grid into four quadrants. One is price point × product range, and the other is online × offline presence.